Home, the admin page in Claude's organization settings that lists an organization's next steps, is generally available on two plans: Team and Enterprise. The claude.com changelog states that it is rolling out from December 14, so that date marks the start of the rollout. Admins on either plan use Home to see on one page what to do next for their organization.